**`debug: true` in the Zoom Meeting SDK for Web**

`debug: true` is the `client.init()` option that enables debug logs in the Zoom Meeting SDK for Web. The client comes from `ZoomMtgEmbedded.createClient()`. In the example from the Zoom plugin's testing guide, part of Anthropic's knowledge-work-plugins repository, the option sits beside `zoomAppRoot`, set to a page element, and `language`, set to `'en-US'`.

```javascript
const client = ZoomMtgEmbedded.createClient();

client.init({
  debug: true,  // Enable debug logs
  zoomAppRoot: document.getElementById('meetingSDKElement'),
  language: 'en-US',
});
```